Keeping agent sessions out of `/admin` on a build server seemed simple to Marcus, so he compared each path with that string. A colleague then asked what happens with `/%61dmin`, `//admin`, or `/ADMIN`.

Marcus's comparison runs in a request hook for Claude Code's self-hosted Agent Proxy, the `request` executable that can block or answer traffic before Anthropic checks it. The hook gets paths and queries still percent-encoded. Before routing, a server can decode the target, drop dot segments, repeated slashes, or `;` parameters, or ignore letter case, so differently written targets can reach the same place.

He has two ways to write the rule. One is to match the form that the server routes on and block any path that is still encoded after one decode. The other is to pass only the targets he lists and block the rest.